A reviewer may want only the memory changes tied to one session, one API key, one file, one kind of operation, or one time window. Claude Managed Agents memory stores (public beta) support each of these when listing memory versions, the snapshots that record mutations: use `session_id`, `api_key_id`, `memory_id`, `operation`, or `created_at_gte` / `created_at_lte` respectively. The most recent change comes first, and the output arrives in pages. The Python SDK method is `client.beta.memory_stores.memory_versions.list`:

```python
for v in client.beta.memory_stores.memory_versions.list(store.id, session_id=session_id):
    print(f"{v.id}: {v.operation}")
```